**Q: Something odd happened in my Claude Code session and I went looking for the debug log, assuming one is always written. Nothing there. Why?**

That assumption is out of date. The release notes for Claude Code 2.1.71 (March 7, 2026) stated that debug logs are no longer written by default. For that reason, the release updated the `/debug` command to toggle debug logging on mid-session:

```
/debug
```

You can run it in the session where you noticed the problem, with no need to restart first. Once logging is on, try to reproduce the odd behavior so that it happens while debug logging is active.